# Troubleshooting a Custom Claude Agent That Underperforms

This entry is for developers building their own agent, meaning Claude calling tools in a loop. Each check compares your design with Claude Code and Computer Use, following the Claude Academy course "Claude with Amazon Bedrock".

**The agent's work does not match your system.**
Check whether it can see the system at all. Nothing about your specific environment is known to Claude in advance, so it needs tools that read the system's present state. Performance depends directly on the quality of that context gathering.

**You are compensating with a long prompt or a retrieval pipeline.**
Claude Code and Computer Use take another route. They collect context by interacting with the environment through tools, and they do not depend on detailed prompts or RAG (retrieval-augmented generation) processes.

**The tool list is large or vague.**
Trim it. Agents work best with few tools, kept simple and well defined. Claude Code and Computer Use each have a small set in which every tool has a clear purpose.

**The agent has no chance to fix its own missteps, or has no clear ending.**
Review the loop. An effective agent keeps executing tools until one of three things happens: it reaches an iteration limit, it encounters an error, or it meets its success criteria. Iterating gives it room for course correction and refinement.

**You cannot tell whether a change helped.**
Write evaluation criteria and test the agent against real scenarios on a continuing basis, with prompts and tool descriptions included in what you test. Rigorous testing is the only dependable way to expose weaknesses and raise reliability.